A data scientist's MCP search tool begins with a stack of `if` statements that check whether the query is long enough and whether the limit is in range. She asks a colleague if there is a recommended way to get rid of them.

Three Python best practices in Anthropic's mcp-builder skill apply. The guide says always to include type hints for function parameters and return values, to define clear Pydantic models for all input validation, and to avoid manual validation by letting Pydantic constraints handle it. Its example model states the limits directly in the fields:

```python
class UserSearchInput(BaseModel):
    query: str = Field(..., description="Search string to match against names/emails", min_length=2, max_length=200)
    limit: Optional[int] = Field(default=20, description="Maximum results to return", ge=1, le=100)
```

The tool then takes the model as a typed parameter, as in `async def example_search_users(params: UserSearchInput) -> str`, and her range checks become constraints on the model.